`principal_type` states what kind of member a Claude Design membership change concerns. It appears on three activities in the Claude Compliance API feed (`GET /v1/compliance/activities`): `design_project_member_added`, `design_project_member_removed`, and `design_project_member_role_updated`. The value "account" means a user, "compartment" means a named access group, and "trusted_service" means an authorized agent.